**Memory tool: what input_schema do I write for it?**

None. On the Claude API, the memory tool is declared with just a `type` and a `name`. It has no `description` and no `input_schema`, unlike a custom tool that you define yourself. In Python the spec looks like this:

```python
MEMORY_TOOL_SPEC = {"type": "memory_20250818", "name": "memory"}
```

Append that dict to the list you pass as `tools`, next to any custom tools. It needs no beta header. The short declaration does not mean there is nothing to build, though. The model triggers memory through tool calls, and your client implements the storage backend along with the commands `view`, `create`, `str_replace`, `insert`, `delete` and `rename`. That gives you control over what is stored and for how long.